**Q: Surely ABC Legal's AI bill just kept rising as more people used Claude?**

It didn't. ABC Legal tracks every dollar of AI spend, broken out by vendor, tool, team and use case. Spend climbed as its Claude Managed Agents fleet went live through spring 2026, then started falling in July while usage kept growing. Anthropic's August 17, 2026 customer story attributes the drop to the company's efficiency work. ABC Legal's approach to cost is deliberate: it pushes spend toward vertical, operational tools and agents where return is measurable, while keeping horizontal chat and ideation usage broad and costs in check.